**We're on the Team plan. Can I let only our engineers use Claude Tag in Slack and block everyone else?**

Not on Team. Restricting Claude Tag by role requires an Enterprise plan, and Team plans have no role-level control. The one restriction available to you is the **Restrict to your organization** toggle, found at **Claude's access > Channels > Slack**, on the **Advanced** tab under **Access**. An Owner of your Claude organization has to change it. With it on, only Slack users who have a Claude account in your organization can use Claude, though the toggle doesn't always require sign-in in Slack Connect channels. It can't separate engineers from other members. Choosing people by role uses the Enterprise toggle **Restrict to roles with Claude Tag access**.